**Import as my own** and **Import sessions only** are the two choices offered when Claude Desktop on third-party (3P) asks whether an export file is the user's own. **Import as my own** should be clicked only for a file that the user made themselves. **Import sessions only** imports the sessions, plus only the projects and attached files that those sessions use. The question appears after the user goes to **Settings > Import & export**, clicks **Import…** and **Choose file…**, selects the zip file, and clicks **Import** at the **Review** step.